**Decision guide: how policy-monitor handles a practice at each stage**

The `policy-monitor` skill in the ai-governance-legal plugin (anthropics/claude-for-legal) checks AI practices against a company's AI policy. What it asks Claude to look at depends on where the practice stands.

**Is the practice still a proposal?** Use direct query mode by describing the practice when calling the skill:

```
/ai-governance-legal:policy-monitor "We want to use AI to automatically flag expense reports for review"
```

From that description Claude is to work out which AI system or capability is being introduced, what it does (assistive work, automated decisions or content generation), whom it affects, and which vendor or model is involved. It also looks for whether humans review the output, whether affected parties are told that AI is involved, and whether any unexpected data flows to a vendor. A vague description earns one clarifying question. A long intake is ruled out because this mode is meant to be fast.

**Has the practice been through triage?** Sweep mode reads saved triage results with a CONDITIONAL or APPROVED outcome. Claude records the classified use case, its assigned tier and its conditions. Three findings are flagged: a new use case category absent from the use case registry, a condition that implies a policy commitment (for instance "must disclose to affected parties"), and a newly approved practice that expands the scope of the policy.

**Was the practice entered directly in the registry?** The use case registry lists approved, conditional and never use cases. An entry can be added without an AI Impact Assessment. For any such entry made since the last sweep, Claude's task is to check whether the policy reflects the approved category.